**Q: One of our older TRES Finance rollup rules matches hardly any sub-transactions today. That means it's dead weight, doesn't it?**

Not on that evidence. The `tres-rollup-rules` skill in the TRES Finance plugin for Claude Code warns: "Never judge an existing rule by its current match count alone". A rule that has been running has already rolled up its pool of sub-transactions. The live, non-rollup ones that remain are just the recent unprocessed few, so a hard-working rule looks idle.

When proposing new rules, the skill has Claude skip any (account, assetKey, direction) tuple that is already covered by an Active or Pending rule.